In a multi-turn Claude API conversation, the reasoning from previous turns keeps taking up room. Those earlier thinking blocks stay in the conversation, where they are counted as input alongside the rest of the history. A developer who wants that context space back can use the feature called thinking block clearing.